The refusal-fallback middleware is built into the Anthropic SDK. Middleware intercepts the SDK's requests and responses, and this one watches for declined requests. When Claude declines a request sent through `client.beta.messages` (the Python spelling), indicated by `stop_reason: "refusal"`, the middleware automatically sends that request again to a fallback model. It runs only if you register it, and on streaming requests it can return the refusal without resending.